**A misspelled part number finds nothing**

A customer types a part number with two digits swapped, and the catalog lookup that Claude calls comes back empty. If the application raises an error at this point, the customer gets no reply. It is better to tell Claude what happened and let the model, for example `claude-opus-5-6` on the Messages API, explain that nothing matched so the exchange can go on. The same handling suits a lookup that fails outright. The tool does this by returning, in place of its usual `search_result` blocks, a plain text block in the tool result:

```json
{ "type": "text", "text": "No results found." }
```